Keepers at a public aquarium want to show an agent their water-quality sheets, and the cluster running it is on Google's cloud. The developer needs to know two things: which role to grant and what to write in the configuration. For self-hosted Claude Managed Agents on Kubernetes, the Files API (in preview) can use Google Cloud Storage as its file store, where file contents are kept. The server's workload identity gets the Storage Object User role on the bucket. The server values file then names the bucket:

```yaml
server:
  config:
    files:
      store: {backend: gcs, gcs: {bucket: <bucket>}}
```

The `gcs` setting takes just the bucket name. That bucket should be private and used for nothing else, with no rules that delete, archive or lock objects.